A data team that wants everyone working from the same queries can certify the ones people should use, and charts built on them display a certified badge. The badge marks a chart as resting on a query the data team has certified. Anthropic released this capability in beta as part of Claude Data (the renamed Claude Dashboards), under the name certified queries.